**What Go code can do with a beta session's threads**

Fetching a thread, listing a session's threads and archiving a thread are the available operations; methods for creating, updating or deleting a thread are absent. Listing takes the session ID and calls GET /v1/sessions/{session_id}/threads. Fetching and archiving take the thread ID and call GET /v1/sessions/{session_id}/threads/{thread_id} and POST on the same path with /archive appended. In the Anthropic Go SDK these are `Get`, `List` and `Archive` on `client.Beta.Sessions.Threads`.

```go
client.Beta.Sessions.Threads.Get(ctx context.Context, threadID string, params anthropic.BetaSessionThreadGetParams) (*anthropic.BetaManagedAgentsSessionThread, error)
client.Beta.Sessions.Threads.List(ctx context.Context, sessionID string, params anthropic.BetaSessionThreadListParams) (*pagination.PageCursor[anthropic.BetaManagedAgentsSessionThread], error)
client.Beta.Sessions.Threads.Archive(ctx context.Context, threadID string, params anthropic.BetaSessionThreadArchiveParams) (*anthropic.BetaManagedAgentsSessionThread, error)
```